**Q: My boss wants a full-year estimate of our Zoom minutes, and it's only April. Is there a way to extrapolate, and how far should I trust it?**

The partner-built Zoom plugin (anthropics/knowledge-work-plugins) offers `projectAnnualUsage(ytdMinutes, currentMonth)` in its minutes-calculation guide. It adds the year-to-date minutes to the monthly average multiplied by the months remaining, which is 12 minus the current month.

```javascript
const monthsRemaining = 12 - currentMonth;
const monthlyAverage = ytdMinutes / currentMonth;
const projectedRemaining = monthlyAverage * monthsRemaining;
const projectedAnnual = ytdMinutes + projectedRemaining;
```

The function also labels its confidence: `'high'` from month 6, `'medium'` from month 3 and `'low'` before month 3. In April, 60,000 minutes gives a 15,000 monthly average, 180,000 projected minutes and `'medium'` confidence.